Four forms of plugin source pass when a Team or Enterprise organization syncs a plugin marketplace to claude.ai. Three are source types, `github`, `url`, and `git-subdir`, and the fourth is a relative path beginning with `./`, for example `./plugins/deploy-tools`. If organization sync rejects an entry in your `marketplace.json` as an unsupported source, check whether the plugin is listed by bare name under `metadata.pluginRoot`. That form is refused, and the remedy is to spell out the path.